**Q: Plugins API scopes on Claude Enterprise: is there a rule of thumb, or do I memorize them endpoint by endpoint?**

Look at the HTTP method. On the Claude Enterprise Plugins API, an Enterprise Admin API key with `read:plugins` is accepted by the `GET` endpoints, and one with `write:plugins` is accepted by the `POST` and `DELETE` endpoints. Listing with `GET /v1/organizations/plugins` is a read, while `DELETE /v1/organizations/plugins/{plugin_id}` falls under the write scope.

Treat the rule as telling you which scope is accepted, since it isn't always the only one. Some endpoints take other scopes as well. Marketplace validation uses `POST`, yet `read:plugins` grants it too, and two scopes besides these also allow reads.